Appliance manuals arrive as PDFs at a spare-parts finder, which wants Claude to point at numbered parts in the diagrams. To stop pages from being shrunk silently, the developer tries adding `"transformations": {"oversized_image": "error"}` to the `document` block.

In the Claude Messages API, the `document` block does not accept that field. It belongs to image blocks, including an image block nested inside a document's content, which takes it like any other. PDF pages are rasterized (turned into images) server-side at dimensions you don't control, so returned coordinates can't be reliably mapped back onto the page.

Rasterize the pages yourself, resize them to fit the model's limits, and send them as marked images:

```json
{
  "type": "image",
  "source": { "type": "base64", "media_type": "image/png", "data": "..." },
  "transformations": { "oversized_image": "error" }
}
```

A page that would still be resized is then rejected with a 400 `invalid_request_error`.